Oskar, who builds tools for a manufacturing company, copied the header of an instruction file from an old YAML config. It has an unquoted `0755`, a reused block defined with an anchor, and the description `R&D budgets &forecasts --- quarterly`. His MCP server is meant to deliver this file to Claude.

The file is the `SKILL.md` of a skill served with Skills over MCP, and its frontmatter (the YAML header) must follow these rules:

* Quote text that YAML can retype, such as `"yes"`, `"12:30"`, or `"0755"`.
* Leave out YAML anchors.
* Keep `---` out of values.
* Put a space after `&`, unless it's inside a word such as `R&D`.

Oskar quotes `"0755"`, writes out the anchored block in full, and fixes the description:

```yaml
description: R&D budgets & forecasts, quarterly
```

He then gives the `frontmatter` in the `skills/list` entry the same fields and values.